# Questions and answers: reviewing Safety Cases from your own S3 bucket

These answers cover Enterprise Frontier Safeguards (EFS, in beta) on Claude Platform with customer-owned storage, where data goes to an Amazon S3 bucket in your account.

**Which bucket do I choose on the Data retention page?**
Choose the same one for **Safety Case and Transcript storage** as for **Sealed Safety Data storage**. A different bucket might not get the files, even when saving works.

**Why did nothing save?**
Anthropic checks at save time whether the bucket is set up for Transcripts and Safety Cases, and a refused bucket stops the whole save. If the setting never appears with the **Enterprise Frontier Safeguards** card selected, ask your Anthropic account team.

**Where do the files appear?**
Anthropic puts Transcripts in `transcripts/` and Safety Case files in `review-cases/`, `review-summaries/`, and `review-notices/`. Your team alone writes `review-responses/`, which Anthropic's roles can't write to, modify, or delete from.

**What does a read-only reviewer need?**
In the user's own IAM policy, allow `s3:GetObject` under those five prefixes, `s3:ListBucket` restricted to them with an `s3:prefix` condition, and `kms:Decrypt` on the key. Grant no S3 access to other prefixes. Resources made by the setup file need no edits.

**How does someone see an older version of a file?**
Add `s3:GetObjectVersion` and `s3:ListBucketVersions`, restricted in the same way.

**How long do files last?**
The setup file's lifecycle rules expire them. Transcripts, Safety Case files, and responses are all covered, each after the number of days set for it.